**Beginner question: how does a PDF file become something Claude's token counter accepts in Python?**

Three steps get you there. Open the file in binary mode (`"rb"`), turn its bytes into a base64 string, and place that string in a `document` block within a user message. Base64 is required, because token counting rejects `url` and `file` sources. With the Python SDK and Claude Opus 5.6:

```python
import base64
import anthropic

client = anthropic.Anthropic()

with open("/path/to/document.pdf", "rb") as pdf_file:
    pdf_base64 = base64.standard_b64encode(pdf_file.read()).decode("utf-8")

response = client.messages.count_tokens(
    model="claude-opus-5-6",
    messages=[
        {
            "role": "user",
            "content": [
                {
                    "type": "document",
                    "source": {
                        "type": "base64",
                        "media_type": "application/pdf",
                        "data": pdf_base64,
                    },
                },
                {"type": "text", "text": "Please summarize this document."},
            ],
        }
    ],
)

print(response.json())
```

You get one total for the PDF and the text prompt together, such as `{ "input_tokens": 2188 }`. The file must meet the Messages API's PDF requirements.